A permission prompt that is pending in Claude Code isn't approved when an agent sends a message, because an agent's message doesn't stand in for your approval. What a message from the agent that launched a subagent does provide is ordinary task direction, mid-task course corrections included. The subagent follows that direction while staying inside its own permission settings.